**The `memory_store` session resource in Claude Managed Agents**

`memory_store` is one of the resource types that a Claude Managed Agents session, a single run of an agent, accepts in its `resources` array. The entry names the store with `memory_store_id` and carries an `access` mode and `instructions`. Attachment is possible only at creation time, so the entry belongs in the `POST /v1/sessions` body.

```json
"resources":[{"type":"memory_store","memory_store_id":"memstore_...","access":"read_write","instructions":"..."}]
```